The `after_id` / `before_id` cursor scheme is what Message Batches, Models and several Admin API endpoints of the Claude API use for pagination. Requests take `after_id` or `before_id`, and responses return `has_more`, `first_id` and `last_id`. These fields stand in place of the `page` parameter and `next_page` field found on most Claude Managed Agents (beta) list endpoints, so paging code written for Managed Agents doesn't carry over. An endpoint's reference page lists its exact pagination fields.